Code that logs a rejected beta name on the Claude API needs to read two levels of JSON. The category and the explanation of the `400` response are nested, while the identifier of the request sits at the top.

```json
{
  "type": "error",
  "error": {
    "type": "invalid_request_error",
    "message": "Unexpected value(s) `invalid-beta-name` for the `anthropic-beta` header. Please consult our documentation at platform.claude.com/docs or try again without the header."
  },
  "request_id": "req_011CcnGfC9fELffo2EALu4Wd"
}
```

The outer `type` only says `"error"`. The nested details are `type` and `message` within the `error` object, and the top-level identifier is `request_id`.